**What is the "S&P - Deterministic Retrieval" plugin in the Claude marketplace?**

It is a plugin listed at claude.com/marketplace/plugins/s-p-global under the tagline "Deterministic access to S&P Global data". S&P - Deterministic Retrieval gives structured, API-driven access to S&P Global data, and its intended users are large language models (LLMs) and agent-based systems that know exactly what they need. The fit is a request that can be stated precisely in advance, since the plugin works from defined parameters and structured queries. Kensho builds it, and the marketplace page carries an "Add to Claude" link.